**Q: When I hand a big job to Claude Cowork, what's my part? Do I just write a good prompt?**

Writing the prompt is the first of four things you do when delegating a multi-step task end to end in Claude Cowork, where Claude works directly with your files, folders, and apps:

1. Write the prompt that describes the task.
2. Answer Claude's clarifying questions.
3. Steer mid-task while Claude executes.
4. Review the deliverable, meaning the output that Claude produced.

For a research brief, for example, you would describe the topic, respond when Claude asks what you mean, redirect it if the work drifts, and then check the finished brief before using it.